Users of a meal-planning chat on Claude Sonnet 5.5 can edit an earlier message and continue. Afterwards, some requests fail with a 400 about an invalid `signature` in a `thinking` block, while similar ones pass.

This is the preserved-thinking history-editing check, which also covers Claude Sonnet 5.5 thinking blocks. A request fails it when the system prompt, tool list or an earlier message changed after the block was produced. With `prefix_mismatch_behavior` unset, a failing request might or might not get the 400.

One remedy is resending with the following, under beta `thinking-binding-controls-2026-08-01` (Claude API, Claude Platform on AWS, Bedrock and Vertex; Foundry unconfirmed):

```json
{
  "thinking": {
    "type": "adaptive",
    "block_binding": {"prefix_mismatch_behavior": "drop_block"}
  }
}
```

Claude Sonnet 5.5 accepts `block_binding` only with thinking on; beside `{type: "between_tools"}`, which turns thinking off, it returns a 400.